A backend developer named Tunde wants the commands that Claude Code runs in its sandbox to talk to one service on an internal machine. That same machine runs several other services on other ports, and he would rather leave them out of the pre-approved list.

Claude Code's `sandbox.network.allowedDomains` setting, the list of destinations that sandboxed commands may reach without a prompt, handles this through an optional `:port` suffix. An entry with the suffix is limited to that one port:

```json
{
  "sandbox": {
    "network": {
      "allowedDomains": ["api.example.com:443"]
    }
  }
}
```

Leaving the port off widens the entry, because an entry without a port matches every port. This matters most for addresses that host many things: a portless `localhost` entry or a portless IP address matches every service running there.